First-call troubleshooting for Claude Models on Google Cloud (Anthropic managed) covers two symptoms:

- **A permission error.** Check that `claude.googleapis.com` is enabled on the project you're calling and that the caller has `roles/claude.user` or `roles/claude.admin` on that project. A new grant or a newly enabled service can take a moment to apply.
- **An empty Usage page.** Usage data can take a few minutes to appear in the Claude Console.